**Why a spoken boundary may not last in a long Claude Code session**

Telling Claude `don't push until I've reviewed` does have an effect in Claude Code's auto mode, because the classifier reads that sentence as a signal to block. It isn't a guarantee, though. Long conversations get compacted, and your sentence may disappear in the process. Even while it is present, a model is interpreting the transcript. Anything important therefore needs to go somewhere that Claude Code applies itself, and that place is a deny rule in your permission settings.